**Moving someone between teams without removing them from the org**

*One of our engineers is switching teams. With the Claude Admin API in Python, how do I put him in the new workspace, and will taking him out of the old one kick him from the organization?*

It won't. `members.remove()` drops a person from one workspace and leaves their organization membership untouched. To add him to the new workspace, pass his user ID and a workspace role:

```python
client.beta.organization.workspaces.members.add(
    workspace.id, user_id=teammate.id, workspace_role="workspace_developer"
)
```

In this snippet, `workspace` is the destination and `teammate` is his record from `client.beta.organization.users.list()`. If he later needs a different workspace role, `members.update()` changes it. All three methods live under `client.beta.organization.workspaces.members`, available from `anthropic` 1.1.0, and need an admin credential.